**Q: My Claude Managed Agents agent uses the `auto` permission policy, so I figured tools never need my sign-off. Yet a run stalled on a tool call. How do I detect that in PHP?**

The `auto` policy can still pause a call. A tool call waits for your decision in two cases: the policy is `always_ask`, or the policy is `auto` and it reaches no determination. The signal is on the tool-use event itself. For both `agent.tool_use` and `agent.mcp_tool_use` events, the PHP SDK exposes `evaluatedPermission`, and the value `ask` means the call is paused.

```php
if (in_array($event->type, ['agent.tool_use', 'agent.mcp_tool_use'], true)
    && $event->evaluatedPermission === 'ask') {
    // paused: send an allow or deny confirmation
}
```

Place this check inside the `foreach` loop over the stream from the beta `sessions->events->streamStream()` method.